**What happens when Claude's MCP connector drops an image from a tool? Does the request fail, and what string should I match to detect it?**

The request doesn't fail. In the MCP connector beta of the Messages API, an omitted image is replaced by a `text` block, which both you and Claude receive, and the response carries on. That text says an image was left out, but avoid matching on it, because the wording can change.

Check `type` on every block in the `mcp_tool_result` content (the tool's output) before treating it as an image. In Python, with `response` as the result of `client.beta.messages.create`:

```python
for block in response.content:
    if block.type == "mcp_tool_result":
        for item in block.content:
            if item.type == "image":
                print("got an image")
```

This check applies even with the `mcp-client-2026-11-21` header, since the API can still omit images.